`POST /webhooks/zoom` is the example route that receives Zoom webhooks in the authentication guide of the partner-built Zoom plugin (anthropics/knowledge-work-plugins). The handler passes the request and the secret in the `ZOOM_WEBHOOK_SECRET` environment variable to `verifyWebhook`, the guide's signature-checking function. If verification fails, it answers with HTTP 401 and the text "Invalid signature" and returns, so the event body is never processed.

```javascript
app.post('/webhooks/zoom', (req, res) => {
  if (!verifyWebhook(req, process.env.ZOOM_WEBHOOK_SECRET)) {
    return res.status(401).send('Invalid signature');
  }
  
  // Process webhook
  const event = req.body;
  // ...
});
```